Entries in `_meta.ui.csp`, the content security policy declaration of an MCP App in Claude, should each begin with a scheme such as `https://` or `wss://`. For two of the lists, `connectDomains` (origins reached with `fetch`, `XMLHttpRequest`, or a WebSocket) and `resourceDomains` (origins of scripts, styles, images and similar files), Claude drops any entry it can't read and still applies the remaining ones. Requests to the dropped origin then fail, and the browser console shows a Content Security Policy error.